The Compliance API's local session family covers sessions run on users' machines while signed in with a Claude Enterprise account. The products are Cowork in Claude Desktop; Claude Code in the terminal, Claude Desktop, or an IDE extension; the Claude Science desktop app; Claude for Microsoft 365 (Excel, PowerPoint, Word, Outlook); the add-ins for Google Docs, Sheets, and Slides; and Claude in Chrome's classic side panel and scheduled shortcuts. `product_surface` reads `cowork`, `claude_code`, `claude_science`, `claude_in_chrome`, or starts with `office_agents`. Coverage is in beta for Claude Science, the Google add-ins, and Claude in Chrome.